To follow Claude's thinking as it streams, a client of the Messages API has to handle more than the deltas for reply text and tool input. With `"stream": true` set, text shows up in `text_delta` and tool input JSON in `input_json_delta`. Thinking output has a pair of its own, and their names are `thinking_delta` and `signature_delta`.